A procurement officer at a publishing house is about to sign a first contract for Claude. A friend at another company told him to save money by buying a chat-only option for editors and a separate option with coding tools for the web team, so he asks for that split.

The friend was describing Chat and Chat + Claude Code, two seat types with different pricing on some existing usage-based Claude Enterprise plans. Both are legacy types and are no longer available for new Enterprise contracts. They exist only in organizations that were provisioned with them before the transition to the single Enterprise seat. The publishing house's new contract will use that single seat, which is priced per user per month, billed annually, and includes Claude Code, Cowork, Chat and more. Usage is billed separately at standard API rates.